**The 200 response of Redact a Memory Version**

Redact a Memory Version, a beta Claude API endpoint, answers a successful call with status 200 and a memory version object, meaning one entry in a memory's history. The sample below shows its thirteen fields with placeholder values, including `"created"` for `operation` and `"memory_version"` for `type`. When a redacted version is retrieved, `content`, `path`, `content_size_bytes` and `content_sha256` are `null`.

```json
{
  "id": "id",
  "created_at": "2019-12-27T18:11:19.117Z",
  "memory_id": "memory_id",
  "memory_store_id": "memory_store_id",
  "operation": "created",
  "type": "memory_version",
  "content": "content",
  "content_sha256": "content_sha256",
  "content_size_bytes": 0,
  "created_by": {
    "session_id": "x",
    "type": "session_actor"
  },
  "path": "path",
  "redacted_at": "2019-12-27T18:11:19.117Z",
  "redacted_by": {
    "session_id": "x",
    "type": "session_actor"
  }
}
```